**Q: Signing in with "Anthropic Console" in VS Code makes an API key for me, right? I just did it and can't find one.**

That used to be the behavior, but it changed. Claude Code 2.1.353 (December 18, 2026) changed the "Anthropic Console" sign-in in VS Code so that it no longer creates an API key on most setups. Finding no new key after that sign-in is therefore normal.

If you want a key created, pick the other sign-in choice, which is labeled "Anthropic Console (API key)". The two labels look alike, so check for the "(API key)" part. The change was described as covering most setups, which leaves some setups where it doesn't apply.